Staging and production each have their own job queue at a company that makes a restaurant menu editor. The developer keeps two copies of the startup command, with different identifiers pasted into each, and would prefer a single command for both hosts.

For a self-hosted environment in Claude Managed Agents (beta), the `ant` CLI worker needs two values. `--environment-id` names the environment to poll for work, and `--environment-key` authenticates the worker with that environment. Each flag also reads from an environment variable that you set on the worker host: `ANTHROPIC_ENVIRONMENT_ID` and `ANTHROPIC_ENVIRONMENT_KEY`.

With those variables set differently on each host, the command needs neither flag:

```bash
export ANTHROPIC_ENVIRONMENT_ID="<this host's environment ID>"
export ANTHROPIC_ENVIRONMENT_KEY="<this host's environment key>"
ant beta:worker poll
```

The key authenticates the worker with one environment, so each host needs the key that matches its ID.